A systems administrator at a private equity firm has been handed a ticket: get the tooling in place so the Claude Office add-in can be pointed at the firm's own cloud. He wants the exact commands.

The tooling is the claude-for-msft-365-install plugin from Anthropic's anthropics/financial-services repository. Installing it takes two commands, run in order. The first adds the repository as a plugin marketplace, and the second installs the plugin from it:

```bash
claude plugin marketplace add anthropics/financial-services
claude plugin install claude-for-msft-365-install@claude-for-financial-services
```

The name after the `@` is `claude-for-financial-services`, which differs from the repository name. One step remains, and it happens inside the session rather than at the shell prompt: he runs `/claude-for-msft-365-install:setup`, the plugin's interactive setup wizard.